An issue in the Claude Cookbooks repository that says a notebook contains a broken link gets checked before a reply is drafted: Claude is instructed to confirm that the broken link is really there. More generally, whenever an issue points to particular files or notebooks, Claude should read them, test the issue's validity, and search for related issues or pull requests that might already address it. These instructions belong to the review-issue command, `.claude/commands/review-issue.md`, in anthropics/claude-cookbooks.